Placing files in a plugin for Claude for Government starts from what each file is for. Files such as `README.md`, `LICENSE` or `CONNECTORS.md` may go at the package root. Extra text files in `.md`, `.txt`, `.json`, `.yaml`, `.yml` or `.csv` format may go there or in custom folders, and those six formats are also what `skills/` takes. Only `.md` files belong in `commands/` and `agents/`, and only `.json` files in `hooks/` and `monitors/`. The manifest and optional `icon.png` live in `.claude-plugin/`. Folder names are case-sensitive and all lowercase.